`group_by[]=description` adds parsed fields to the response of `/v1/organizations/cost_report`, among them `model` and `inference_geo` (the data residency dimension, which reflects inference geography). The endpoint's other grouping is by workspace, written `group_by[]=workspace_id`. Both apply to the Cost API in the legacy Usage and Cost API for Claude Console organizations, called with Admin API credentials:

```bash
curl "https://api.anthropic.com/v1/organizations/cost_report?\
starting_at=2025-01-01T00:00:00Z&\
ending_at=2025-01-31T00:00:00Z&\
group_by[]=description" \
  -H "anthropic-version: 2026-10-21" \
  -H "x-api-key: $ANTHROPIC_ADMIN_KEY"
```